**`PromptReference` (MCP schema 2026-07-28)**

`PromptReference` identifies a prompt in the Model Context Protocol (MCP). One place it appears is the `ref` parameter of a `completion/complete` request, which a client sends to ask the server for completion options. The `type` field is required and fixed at `"ref/prompt"`, the `name` string is required, and the `title` string is optional.

```ts
interface PromptReference {
  name: string;
  title?: string;
  type: "ref/prompt";
}
```